A junior developer who recently switched to Laravel keeps learning in code review that the framework has its own way of doing things. He would like guidance on those conventions while he is writing the code, before a reviewer sees it.

Laravel Boost, a development toolkit plugin in the Claude marketplace, is aimed at that moment. Its listing says that running the plugin as an MCP server enables real-time assistance with Laravel's conventions and best practices while you code. The listing ties this to access: the server, run via `php artisan boost:mcp`, gives Claude direct access to the application's structure and capabilities. In practice, the junior developer asks Claude for help with a Laravel task as he works on it, such as setting up routes or writing a migration.